**Where a channel's `slch_` identifier appears in setting origins**

An identifier beginning with `slch_` names the channel at the channel level of a Claude Tag setting's origin. The public beta Anthropic Terraform provider exposes it through the `anthropic_beta_claude_tag_slack_channels` data source as the read-only string `slack_channel_id`, the only attribute of the `slack_channel` object under `items.sources.reply_mode` and `items.sources.model`. The data source's optional argument of the same name is different, since that argument takes Slack's own identifier for a channel.

```text
items.sources.reply_mode.slack_channel.slack_channel_id
items.sources.model.slack_channel.slack_channel_id
```